`skipped a deployment's scheduled runs` is the text to search for in a self-hosted Claude Managed Agents server's log to find scheduled runs that were skipped. One situation that causes skips is an outage in which every server is down. When it ends, only the latest missed run of a scheduled deployment starts, and that happens only if the run is less than an hour late.